The Countersignatory plugin in the Claude marketplace, which lets an agent buy a human's approval, verification or judgment, provides five tools:

- `countersignatory_quote`
- `countersignatory_register_interest`
- `countersignatory_spot_index`
- `countersignatory_place_order`
- `countersignatory_get_order`

Between them these tools cover pricing a task, recording demand for markets that are not yet live, viewing going rates, creating an order, and retrieving the order's status and answer.